Suppose a workspace with the ID `wrkspc_01AbCdEf23GhIj` already exists and you want the Anthropic Terraform provider to manage it. Terraform can write the resource block for you: `terraform plan -generate-config-out=generated.tf` produces it, you fill in the values it lacks, `terraform plan` verifies the outcome, and `terraform apply` finishes the job. For any resource type, look up the import ID on its Terraform Registry reference page. Before generating anything, add the `import` block that starts the process:

```hcl
import {
  to = anthropic_workspace.research
  id = "wrkspc_01AbCdEf23GhIj"
}
```